A QA engineer has to check a guided questionnaire that takes over an hour to finish. Running it end to end after each tweak is too slow, and she expects to need a special short mode written in code.

Nick Benyo, a software engineer at Jamf, handled a similar case with an instruction. Jamf had built a self-evaluation skill in Claude Cowork, a guided conversation whose typical session runs 60 to 90 minutes. To test it, Benyo told the skill to sample a few questions from each competency instead of running the full set. He told Anthropic that it adjusted on the fly, with no code change and no redeployment. In his words, "The test framework was up and running in a single prompt." He said testing was just as fast as the build, which took under 45 minutes.